**When is plain text extraction not enough for a .docx? Need comments and metadata.**

Both of those call for raw XML access, according to the docx skill shown in Anthropic's guide "How to create Skills" (November 19, 2025). A .docx file is essentially a ZIP archive of XML files and other resources, and raw access means unpacking it and reading that XML. The skill lists five features that need it: comments, complex formatting, document structure, embedded media and metadata. It unpacks a document with this script:

```bash
python ooxml/scripts/unpack.py <office_file> <output_directory>
```

Comments are stored in `word/comments.xml`, and embedded images and media files are in `word/media/`.